**Q: When I want Claude Cowork to draft a board update or prep me for a meeting, I figure I should point it at actual files rather than just describe the goal. Right?**

Yes. Anthropic's Claude Cowork Product Guide rates "Draft a board update" and "Help me get ready for tomorrow" as less effective. Its illustrative board-update prompt uses /Templates/Board Update Q1.docx for structure, the 'Q2 KPIs' sheet for metrics, and the last three weekly updates in /Updates/2026 for tone and recent context, then specifies "One page, no jargon." Its meeting-prep prompt pulls notes from the last two Acme Corp calls, open feedback items tagged 'Acme', and a month of #acme-account Slack threads. It also defines the deliverable: a one-page brief on where things left off, likely questions, and what to push on.